A procurement team with 2,500 vendor contracts wants a budget before summarizing them with Claude Opus 5.6. It summarizes a handful first. Say one response used 50,000 input and 4,000 output tokens: at $4.00 and $20.00 USD per million, that costs $0.20 plus $0.08, or $0.28. If the handful averages $0.28, scaling to 2,500 contracts gives $700 USD. The rates for this calculation come from the Claude API Pricing page.